Olga's Model Context Protocol (MCP) server works when she calls it directly, yet it reports a missing header when a request arrives spelled `mcp-method` in lowercase. Her code looks up the exact string `Mcp-Method` in a dictionary and finds nothing.

The bug is in the lookup. SEP-2243, the MCP proposal created 2026-02-04 that mirrors JSON-RPC fields into Streamable HTTP headers, points out that header names, which RFC 9110 calls "field names", are case-insensitive. MCP clients and servers MUST compare header names without regard to case, so `Mcp-Method`, `mcp-method` and `MCP-METHOD` all identify the same header, and the same goes for `Mcp-Name`. Olga should normalize names or use a case-insensitive comparison before reading them. The SEP has Final status and is preserved as a historical record, so the current MCP specification remains the authoritative reference.